Once enabled on a self-hosted Claude Managed Agents server, `web_search` and `web_fetch` open paths for session text to travel outward. Search queries and fetched URLs can contain text from the session, and they can carry it to the search service that your inference provider uses and to the sites an agent reads. If queries and URLs must stay under your control, use your own MCP server for web access.